**Which IDC Quanta tools have to do with datasets and queries? I need the exact names.**

Those are the tools with the `qda` prefix. The IDC Quanta connector, which links Claude to IDC's research library, lists seven of them on its Claude marketplace page:

- `qda_qda_execute_query`
- `qda_qda_export`
- `qda_qda_gather_context_for_dataset`
- `qda_qda_list_attributes_values`
- `qda_qda_list_datasets`
- `qda_qda_list_libraries`
- `qda_qda_list_profiles`

Each name repeats `qda` twice at the start. Four of the seven are list tools, named for attribute values, datasets, libraries and profiles. The other three are named for executing a query, exporting and gathering context for a dataset. Together they make up seven of the connector's 24 tools.